An SEO consultant's agent is crawling three client websites, each in its own script. One client has just ended the contract, and the consultant would like to stop that crawl while the other two carry on.

In Claude Managed Agents with async tools (beta, header `managed-agents-2026-04-01`), ending only part of the primary thread's work starts with a `user.message`, such as "Please end the crawl of the bakery site." The agent can list the thread's open scripts and end the one meant. The server then closes that script's open calls.

This is a request, and the agent might not act on it. If the crawl must end, send a `user.interrupt` event instead. An interrupt is broader: it ends every open script of the threads that it reaches, so the other crawls on that thread end too.